**Giving qualitative feedback on skill outputs in Claude Code**

Pass or fail grades aren't the only input to a skill evaluation, because you can also look at every output yourself and note what you think of it. Those notes carry forward, since the following iteration reads them. With the skill-creator plugin for Claude Code, this inspection happens in an HTML report, which is opened by the plugin's review viewer.